**Does my answer to Claude Code's 400K autocompact prompt also affect cloud sessions?**

It can. The prompt "Autocompact now defaults to 400k tokens" asks which native 1M models compact near 400K. If you're signed in with a claude.ai subscription, your **Apply** or **Keep** answer can carry over to cloud sessions.

If a new cloud session doesn't follow it, save or clear the window yourself. Run `/autocompact` with a size, such as `/autocompact 1M`, to save it to your account for the current model, or `/autocompact auto` to clear it. Do this outside a project thread, with `CLAUDE_CODE_AUTO_COMPACT_WINDOW` unset. In the terminal or VS Code, you need Claude Code v2.1.340 or later with feature-flag fetching on. Project threads, cloud scheduled tasks, and self-hosted sessions don't use the size saved to your account.